**Q: Some of our internal hosts are IPv6-only. Can Cowork tasks in Claude Desktop reach them? We're on Claude for Government with a mix of Macs and Windows PCs.**

There is a setting for that. Claude for Government release 2026.09.10.1 added "IPv6 in the sandbox" under Config > Access and models, at the tenant, organization, and group levels. It is off by default, so an admin has to turn it on. When it is on, Claude Desktop on macOS and Windows lets tools in its sandbox reach IPv6-only hosts during Cowork tasks. One condition came with it: the setting takes effect once a Claude Desktop release that supports it is available, so turning it on is not enough without such a release.